The organizer of a board-game club built a Discord bot for Claude Code and does not want acquaintances adding it to servers of their own. He asks where that is controlled.

For the Claude Code Discord plugin, from Anthropic's claude-plugins-official repository, the first gate is the **Public Bot** toggle. It sits on the Bot tab of the Discord Developer Portal, it is on by default, and it determines who may add the bot to new servers. Once he switches it off, his own account is the only one able to install the bot. Discord itself enforces this restriction; the plugin's process does not. The setting matters because Discord allows DMs only between accounts sharing a server, so each installation affects who can message the bot.